**Subagent, lead, session: the order of setup**

Three steps produce a lead agent with one delegate in Claude Managed Agents (beta). First, create the delegate, for example a researcher on `claude-haiku-5-5`. Second, create the lead, which may use another model such as `claude-opus-5-6`, and pass it the researcher's ID. Third, create a session that references the lead. The link made in the second step is this Python argument:

```python
multiagent={
    "type": "multiagent_20261001",
    "subagents": {
        "type": "enabled",
        "predefined_agents": [{"type": "agent", "id": research_agent.id}],
    },
},
```

On Amazon Bedrock the `multiagent` block accepts only the `coordinator` type, so this form doesn't apply there.